**I thought a model could only request one tool per turn in MCP sampling. My result came back with two tool requests. Is that a bug?**

No, that is allowed behavior. Model Context Protocol sampling, the mechanism by which a server requests an LLM generation through the client, lets models make multiple tool use requests in parallel by returning an array of `ToolUseContent` blocks. The major provider APIs support this. The Claude API handles parallel tool use natively, Gemini handles parallel function calls natively, and OpenAI supports parallel tool calls, which can be disabled in OpenAI's API with `parallel_tool_calls: false`.

Sampling is deprecated as of protocol version `2026-07-28`. New implementations SHOULD NOT adopt it, and existing ones SHOULD migrate to integrating directly with LLM provider APIs.